The Zoom Layers API lets an app take over a meeting's video display and create a custom layout, according to the Immersive Experiences guide in the Zoom plugin for Claude (part of Anthropic's knowledge-work-plugins repository). The guide lists podcast formats, talk shows, classrooms, game shows and branded meeting experiences as the kinds of layout that can be made this way, each one replacing Zoom's standard gallery view.